A "50% off everything" promotion has shown up as an expense on Jonas's dashboard. His listener, a TypeScript script in the email-agent demo (anthropics/claude-agent-sdk-demos) that processes incoming mail, records whatever the classification step returns.

The Finance Email Tracker example in the demo's UI State and Components Specification puts a guard directly after its `context.callAgent` call:

```typescript
if (!classification.isFinancial || classification.confidence < 0.7) {
  return {
    executed: false,
    reason: `Not a financial email (confidence: ${classification.confidence})`
  };
}
```

Either condition ends the handler: `isFinancial` being false, or `confidence` falling below 0.7. A value of exactly 0.7 on a financial email passes. The returned `reason` includes the confidence figure. Because this check comes before any `uiState` or `addLabel` call, a rejected email changes neither the UI state (the persistent data behind the dashboard) nor the message's labels. Jonas adds the same block ahead of his own writes.